# Acceptance criteria: the turn-ending job

**Story.** On a self-hosted Claude Managed Agents server, an operations team wants a job that ends unfinished turns after a paused agent is unpaused. The need arises when a session's last model call failed or returned empty: the next message can make the server repeat that call, and the agent can then call tools before it has read the message. A late or repeated tool result can restart a failed call too.

**The job is accepted when:**

1. It runs as an administrator, after the unpause.
2. It covers every session of the agent that hasn't ended, plus sessions of coordinators that use the agent and aren't paused.
3. It sends each session a `user.interrupt` event with nothing else in the request.
4. It waits a few seconds, reads the session's status, and lists events with `order` set to `desc` (`Order` in C# and Go), newest first.
5. It doesn't trust one interrupt. An interrupt closes open tool calls, but the agent can then answer an earlier message and call tools.
6. It repeats items 3 and 4 until the session is `idle` and no `session.thread_status_running` event is newer than the last interrupt.
7. It also exits the loop if the session is `idle` and its newest `session.status_idle` event has a `stop_reason.type` of `budget_reached`.
8. It reports sessions that exited under item 7, because raising or removing the budget can let that turn continue. Where it must not, an operator copies the files and then archives the session. No new pause is needed, but archiving is permanent and can cost the session `/workspace`.
9. Applications and the team's own workers stay held back until the last session is done.